When a financial statement has missing values, there are two suggested ways to handle them: use industry averages or exclude them. That advice is one of five best practices, the others being to always validate data completeness before calculating, to consider industry context when interpreting ratios, to include period comparisons for trend analysis, and to flag ratios that are unusual or concerning. The list appears in the SKILL.md of analyzing-financial-statements, a custom skill for Claude in Anthropic's claude-cookbooks GitHub repository.